**Checking how much of a gateway cap is used**

Developers behind a Claude apps gateway can see how far they are into their spend cap, and when it resets, from within Claude Code. The version requirements differ by side: v2.1.225 or later on the gateway server and v2.1.251 or later locally. For a one-off look, run `/usage` and read the bar labeled **Spend limit**. For a custom status line script, read the `rate_limits.spend_limit` object from the input that Claude Code supplies.